A developer at a publishing house wants one team's Workspace to use the company's own cloud bucket. The request is rejected, and she wonders which storage choices that Workspace will take.

The error she received from the Claude API is `external_storage_not_available`, returned with HTTP status 400. External Storage is the beta feature for registering a bucket in the organization's own cloud account. This code says that External Storage isn't available for this Workspace, so `internal` storage is the only kind accepted.

The code alone doesn't give the reason. The details object, `BetaExternalStorageNotAvailableErrorDetails`, carries only the code:

```json
{"error_code": "external_storage_not_available"}
```

The explanation is in the error's `message`, so she should read that text to learn why this Workspace is limited to `internal` storage.